The treasurer of an animal rescue wants the team to use Claude, but the board watches every expense, and he is not sure whether a charity pays the same as a business. He also wants to know whether Claude can work with the kind of tools that nonprofits use to track gifts and donors.

Claude has nonprofit pricing. The guide that explains how to access it is "Getting started with Claude for nonprofits" on Claude Academy, listed under "Start here" in the Claude for nonprofits collection. The same guide teaches two further steps: connecting Claude to fundraising and donor management tools, and getting a team started. The treasurer can read it before the next board meeting and arrive knowing how the rescue would obtain the nonprofit pricing and how to bring his colleagues on board.